# How the zoom-meeting-sdk-windows Skill Organizes Its Documents

The zoom-meeting-sdk-windows skill belongs to the partner-built Zoom plugin in Anthropic's knowledge-work-plugins GitHub repository. Its subject is the Zoom Meeting SDK for Windows, a native C++ SDK for embedding Zoom meetings in Windows desktop applications. The skill says its documents were created from actual debugging of a non-functional Zoom SDK sample, and it sorts them into four types: Concepts (why and how), Examples (complete working code), Troubleshooting (problem solving) and References (lookup information).

**Concepts.** Two documents are listed under this type. The SDK Architecture Pattern gives the universal implementation pattern, and it is where the skill sends anyone asking "How do I implement [feature]?" The Singleton Hierarchy is a navigation guide to the SDK's services and runs 4 levels deep.

The first of these rests on the skill's claim that the SDK's design is consistent. Every feature follows the same 3-step pattern: get a controller, implement an event listener, then register and use it. Controllers are singletons, meaning that one shared instance exists, and listeners use the observer pattern, meaning that they are notified when events occur. In the skill's view, a developer who learns the pattern once can implement any feature.

**Examples.** The working code covers nine topics:

1. JWT authentication
2. Raw video capture with YUV420, including recording versus streaming
3. SDK-rendered video containers for a custom UI
4. Creating, managing and joining breakout rooms
5. Sending and receiving chat messages with rich formatting
6. Live transcription and closed captions
7. Local MP4 recording with a permission flow
8. Screen share raw data capture
9. Sending raw data as a virtual camera, microphone or share